Sending a team's response to a Safety Case on Claude Platform is allowed by the scope `write:compliance_review_cases`. Listing and reading Safety Cases, along with Safety Notices, is allowed by a separate scope, `read:compliance_review_cases`. A developer using the beta Safety Cases API, part of the Compliance API, does not have to request either one, since any Console Admin API key that has access to the API comes with the pair automatically.